A secondary school teacher named Idris is planning a staff workshop on AI tools. His notes are a pile of unrelated observations, and he wants a ready-made outline that breaks the subject into a handful of themes.

The Claude Academy course "AI Capabilities and Limitations" gives him one. Its middle consists of four core topic sections, in this order: Next Token Prediction, Knowledge, Working Memory and Steerability. An opening section called "Getting started" comes before them, and a closing section called "Putting it all together and next steps" comes after them. Idris can work through the course at academy.claude.com in that sequence and then plan his workshop the same way, with an introduction, four themed blocks and a wrap-up.